**How fast does a pause kill commands on self-hosted Claude Managed Agents? We found a file written after I hit pause.**

It depends on the worker. The sandbox images that ship with the release usually end running commands at once, or within about 30 seconds if the worker still responds. Other workers can run those commands to completion.

Your late file may have been queued. While the agent's status is `pausing`, any worker can start a queued command or file write, including one that the session history marks as interrupted. The history therefore doesn't prove that a call had no effect.

For running and queued work alike, stop the sandbox yourself, then check whether the last tool calls actually took effect.